A theater's lighting assistant has a custom tool named `wait` that inserts a pause between two cues. The developer is now adding a slow stage-preview render, answered early with `status: "running"`, and hopes that the existing tool covers the requirement for a wait tool.

It doesn't. Async tools on the Messages API (Claude Opus 4.8 and newer) need the wait tool with its fixed type, and a custom tool that happens to share the name doesn't count. The two also can't be in `tools` together, and the wait tool's `name` is always `wait`, so the custom tool is the one to rename.

Call the cue tool something like `insert_cue_pause`, update its handler, and add this entry beside it:

```json
{ "type": "wait_20261101", "name": "wait" }
```

A `wait` call then means that Claude has nothing else to do or say until a result arrives.